**I'm fairly new to Zoom integrations, and I assumed workforce management data would sit under `account:read:admin` with the other account stuff. Is that where I should look?**

No. In the Zoom plugin's classic OAuth scopes reference, found under `partner-built/zoom-plugin` in Anthropic's knowledge-work-plugins repository, workforce management has its own category named workforce_management. The classic Zoom OAuth scope listed there is `workforce_management:read:admin`, and its description reads "View workforce management information". By comparison, the same reference puts `account:read:admin` in the Account category as "View account info", with APIs such as Get account settings and Get locked settings.